**Worked example: from the current user to a new Asana project**

This walkthrough follows the Asana REST API reference in the asana-api skill of Anthropic's anthropics/claude-tag-plugins repository. All paths sit under `https://app.asana.com/api/1.0`, and the skill's runtime injects the value of `ASANA_TOKEN`, so a placeholder works there.

First, identify the caller. `GET /users/me` returns the authenticated user, and adding `opt_fields=name,email,workspaces.name` also returns the workspaces that user belongs to. A read needs the `Authorization` and `Accept` headers.

```bash
curl -H "Authorization: Bearer ${ASANA_TOKEN}" \
  -H "Accept: application/json" \
  "https://app.asana.com/api/1.0/users/me?opt_fields=name,email,workspaces.name"
```

Second, pick a workspace. `GET /workspaces` lists the caller's workspaces and organizations. On `GET /workspaces/{workspace_gid}`, where `workspace_gid` is the workspace's string identifier, the field `is_organization` separates an organization from a bare workspace. Members appear at `GET /workspaces/{workspace_gid}/users`. Alternatively, `GET /users` lists users but requires the `workspace` parameter, and `GET /users/{user_gid}` accepts `me` or an email address in place of the identifier.

Third, create the project. Because this is a write, the request adds `Content-Type: application/json`.

```bash
curl -X POST -H "Authorization: Bearer ${ASANA_TOKEN}" \
  -H "Accept: application/json" -H "Content-Type: application/json" \
  -d '{"data":{"name":"Website refresh","workspace":"WORKSPACE_GID"}}' \
  "https://app.asana.com/api/1.0/projects"
```

The body of `POST /projects` takes `name`, `workspace` (or `team`), `notes`, `public`, `color` and `default_view`. Afterward, `GET /projects` lists projects by `workspace` or `team`, with a boolean `archived` parameter. An update through `PUT /projects/{project_gid}` should send only the changed fields under `data`, and `DELETE /projects/{project_gid}` deletes the project.